# How Claude Managed Agents Discovers Skills in a Mounted Repository

Claude Managed Agents, a beta of the Claude Platform used with the beta flag `managed-agents-2026-04-01`, can supply an agent with skills taken from a GitHub repository. A skill is a directory containing a `SKILL.md` file of instructions. The mechanism has two stages, discovery and use.

**Discovery** happens at session start. When a session mounts a GitHub repository, the harness that runs the agent scans `.claude/skills/` at the repository root. For every skill it finds, it adds three things to the agent's system prompt: the skill's name, its description, and its path inside the sandbox. That root directory is the only place scanned. Each skill needs its own directory with `SKILL.md` at the top level, which is the convention Claude Code uses.

```
your-repo/
└── .claude/
    └── skills/
        └── another-skill/
            └── SKILL.md
```

**Use** follows a read-then-follow protocol. The agent's model, for example `claude-sonnet-5-5`, matches each request against the skill descriptions. When one matches, it opens that skill's `SKILL.md` with the built-in `read` tool and carries out the instructions, including any scripts or reference files that ship with the skill.

The description links the two stages, because it is the text the model weighs when deciding whether to open the file. It should be written as a trigger that says what the skill does and when to reach for it.

Discovery is limited to Anthropic-hosted environments, whose type is `anthropic_cloud`. Self-hosted sandboxes do not clone GitHub repositories, so the feature is out of scope for them.